The Working Session is the regular meeting of the MCP Tasks and Events Working Group, the Model Context Protocol group responsible for Tasks and for server-initiated notifications. It takes place weekly and lasts 30 minutes. Its purpose is technical discussion and proposal review, and the group's meetings are published at meet.modelcontextprotocol.io.